**Q: Which AWS account number will Anthropic's requests come from when it writes to our Enterprise Frontier Safeguards bucket?**

They start from `804820989669`. In customer-owned storage on Amazon S3, a feature of Enterprise Frontier Safeguards (EFS, in beta), you create IAM roles in your AWS account. Anthropic assumes those roles from its account `804820989669`, then does its work in Amazon S3 and AWS KMS as those roles.

An organization-level policy can stop this. If your AWS organization has a resource control policy (RCP) that denies AWS STS actions to principals outside the organization, AWS refuses Anthropic's requests to assume the roles. The roles' trust policies don't override that refusal, whatever they say, so the RCP itself needs an exception for Anthropic's account.